**Does one API request equal one code run? I'm writing a parser for `code_execution` responses and want to grab just the first result.**

Don't build on that assumption. With server-executed tools enabled, a single Claude API request might trigger several code executions or web searches before any response comes back to your application. Anthropic's servers run an internal loop, feeding each output to the model, which then determines whether to go another round.

Your parser should therefore expect multiple `server_tool_use` blocks, the blocks that show what ran and what came back, and handle all of them. Also read `stop_reason`: `"pause_turn"` means the loop reached its iteration limit while Claude was still working, so more remains to be done.